By default, the egress policy of the Claude Enterprise MCP tunnel Helm chart allows pods in the release's namespace. That rule ends as soon as one MCP server entry is listed, so same-namespace servers must then be named along with the rest. An entry takes either of these shapes:

```yaml
- {labels: {app: docs-mcp}, namespace: docs, port: 8080}
- {cidr: 10.0.12.7/32, port: 9000}
```

The entries go under `networkPolicy.egress.mcpServers`. An install that doesn't use the egress policy omits `networkPolicy` from `values.yaml`.